**We're on AD FS, and I entered our relying party's GUID as `resource` for the Claude Desktop gateway sign-in. It doesn't match. What am I missing?**

The GUID has no scheme. In Claude Desktop on third-party (3P), a `resource` value without a scheme in the `inferenceGatewayOidc` object is sent as `https://<value>`, so a plain name or GUID does not match the trust.

For AD FS, `resource` must be one of the relying-party trust's identifiers. Add an `https://…` or `urn:…` identifier to the trust, then enter that same identifier as `resource`. The attribute is for use only with `bearerTokenType` set to `access_token`, and users must sign in again after you change it. `inferenceGatewayOidc` is deprecated in favor of `inferenceIdpOidc` but keeps working.